**Create workspace** is the Claude Console flow, found on the Workspaces page, that a company on Claude Platform follows to build an Enterprise Frontier Safeguards (EFS) workspace linked to one customer who holds their own bucket. Four selections go into it: **Use this workspace exclusively for one of your customers**, **Enterprise Frontier Safeguards**, the customer's bucket for both storage settings, and the customer's encryption key if one was added. The setup requires the Organization Admin role. The workspace's customer can't be changed or removed afterward.